**Organizations that aren't offered External Storage**

Not every organization is offered External Storage, the Claude API beta feature for registering an Amazon S3 or Google Cloud Storage bucket that the organization owns. When such an organization calls `POST /v1/organizations/external_storage` with the `efs-2026-10-01` beta header, the request fails with HTTP 400. Reading the error's `message` shows either which kind of organization is meant or, when none is named, a direction to get in touch with your Anthropic account team. The value of `error.details.error_code` in this case is `organization_not_eligible`.